**My test-writing agent in Claude Managed Agents needs nearly every tool, just not the web. Do I really have to enumerate each tool I want?**

You don't. Build a deny-list instead: enable the whole `agent_toolset_20260401` toolset in `default_config`, then name the exceptions in `configs`. To drop web access, disable `web_fetch` and `web_search`. In the Python SDK, pass this to the beta `client.beta.agents.create` call:

```python
tools=[{"type": "agent_toolset_20260401",
        "default_config": {"enabled": True, "permission_policy": {"type": "auto"}},
        "configs": [{"name": n, "enabled": False} for n in ("web_fetch", "web_search")]}],
```

The rest of the toolset stays on, which fits an agent that adds test files and runs them. The reverse arrangement, `"enabled": False` by default with a few tools turned on, is the one for narrow agents such as a read-only reviewer.